Right after creating a workspace for his data team, Olu lists who belongs to it and gets zero people back. He is the organization's admin, so he suspects that his script failed or that he has locked himself out.

Nothing is broken. In a Claude Console organization, admins and billing users are implicit members of every workspace, and the Admin API leaves them out of the member list. With the Python SDK (`anthropic>=1.1.0`) and an admin credential, the list shows explicit members only:

```python
members = list(client.beta.organization.workspaces.members.list(workspace.id))
for m in members:
    print(m.user_id, m.workspace_role)
```

Everyone who is neither an organization admin nor a billing user needs an explicit workspace role, such as `workspace_user`, `workspace_developer`, or `workspace_admin`. Olu's analysts will appear in this output once he grants each of them one.